# How to get the tokens and run setup for Daily brief

Daily brief is a Claude Managed Agents quickstart in anthropics/claude-quickstarts that posts a weekday brief to Slack. These steps take it from nothing to a created deployment whose schedule is paused.

**Before starting.** Install `jq` and the `ant` CLI, version 2.0 or later. Sign the CLI in with `ant auth login` or supply an `ANTHROPIC_API_KEY`.

**Step 1: the Slack app.** Open the creation link in the README, which is `slack/manifest.yaml` in URL-encoded form, and install the app to the workspace. The manifest requests two bot scopes, `channels:history` and `chat:write`. Copy the Bot User OAuth Token (`xoxb-...`) from OAuth & Permissions. Then type this in every channel the bot should read and in the channel it should post to:

```
/invite @Daily brief
```

The bot has no access beyond those invitations.

**Step 2: the GitHub token.** Create a fine-grained personal access token for the repositories to be covered, with read-only access: Contents: read and Pull requests: read. The README warns against granting more, because the agent runs every GitHub tool without asking.

**Step 3: setup.** Put both tokens in `.env` and run the script:

```bash
cp .env.example .env        # put the two tokens in it
agents/setup.sh
```

A single `ant apply` creates the agent, environment, memory stores, vault (the store for credentials) and deployment in the workspace. The script then adds the two credentials to the vault, so no secret ever passes through `ant apply`. It finishes by attaching the vault to the deployment and pausing the schedule.